**Q: I'm new to this. When the chief of staff agent from the Claude cookbooks writes a strategic brief, what's supposed to go at the very top, and how long is it meant to be?**

The brief starts with an Executive Summary. In the `strategic-brief` slash command, which belongs to the Claude Agent SDK chief of staff example in Anthropic's claude-cookbooks repository, that part is specified like this:

```markdown
## Executive Summary
- Key recommendation (1-2 sentences)
- Critical metrics impact
```

Two things are requested. The first is the key recommendation, kept to one or two sentences. The second is the impact on critical metrics. Only the recommendation carries a length limit in the command; the metrics item has none stated, and the command does not list which metrics count as critical.